**Our agent runs in a container image with no custom CLI path set, and the Claude Code binary that ships with the Agent SDK won't start there. Why?**

When the Claude Agent SDK's bundled Claude Code binary fails to launch inside a container image, there are two usual causes. The binary may not match the container's architecture or libc, or it may have lost its execute permission while the image was being built.

Two fixes address this, in either the Python or the TypeScript SDK:

- Reinstall the SDK as a step of the image build, so the bundled binary matches the container's platform.
- Rebuild the image for the architecture it will actually run on.